A seventh-grade math teacher notices that the third-grade handouts down the hall have ruled lines under questions, and he wants to know when his own worksheets from Claude would get them.

In Anthropic's k12-lesson-plan-creation skill (repository anthropics/k12-teacher-skills), the guide claude-artifact.md puts handwriting lines only under full-sentence answers. In K–5 they appear by default. From grade 6 up they appear where `lesson.json`, the file holding the lesson's content, marks the answer box `ruled: true`, or where the teacher asks for them. Students do math work in open space, so a computation gets no lines. A math task whose answer is a written response, however, follows the regular rules for handwriting lines. For his grade, that means he can ask for them on a written explanation. Wherever lines are drawn, they must all be the same distance apart.